**Develop → Build App in the Zoom App Marketplace**

Develop → Build App is the menu path that a developer clicks in the Zoom App Marketplace portal to begin a new Zoom app. The Marketplace reference in the Zoom plugin, a partner-built Claude plugin in Anthropic's `knowledge-work-plugins` repository, places it third in a five-step start:

1. Go to marketplace.zoom.us.
2. Sign in with a Zoom account.
3. Click **Develop** → **Build App**.
4. Choose an app type.
5. Configure the app settings.